Yua is a computer science student with a wide monitor. In VS Code she wants her file tree on the left and her Claude Code conversation on the right, both visible at once.

Claude Code 2.0.56 made that layout possible. Its VSCode extension added support for VS Code's secondary sidebar, allowing Claude Code to be displayed in the right sidebar while the file explorer stays on the left. Two conditions apply. She needs VS Code 1.97 or later, and she has to set sidebar as Preferred Location in the config.

When Yua runs Claude Code in a terminal instead, another 2.0.56 addition is relevant: a setting to enable or disable the terminal progress bar (OSC 9;4).